**Which line is my test helper missing?**

*New to the Claude Java SDK. I copied this helper from an older project written against v2, and `build()` throws on the version we use now, which targets API version `2026-10-21`:*

```java
HttpRequest request = HttpRequest.builder()
    .method(HttpMethod.GET)
    .build();
```

The helper never sets a base URL. The Java SDK for `2026-10-21` requires one on any `HttpRequest` you build yourself and throws an `IllegalStateException` without it, whereas v2 accepted the omission. Call `baseUrl` on the builder before `build()`:

```java
HttpRequest request = HttpRequest.builder()
    .method(HttpMethod.GET)
    .baseUrl("https://api.anthropic.com")
    .build();
```

Pass a real string there. The builder's `baseUrl(String)` method does not accept `null` in this version.